Stripping nested search results out of a Claude API response does not save tokens. When web search runs from code execution, what Claude actually reads is the code's output, so the raw search blocks can be present or absent without altering usage. The reason to drop them is that a workflow doesn't need that content. The option in question, available from `web_search_20260318` onward, is `response_inclusion` set to `"excluded"`:

```json
{"type": "web_search_20260318", "name": "web_search", "response_inclusion": "excluded"}
```